Halfway through adding a long-running agent to a construction-estimate tool, a contractor creates a helper module of raw HTTP calls. Her reasoning is that Claude Managed Agents is in beta in the client libraries, so the endpoints for agents and sessions are probably not wrapped yet.

They are wrapped. The Anthropic SDKs include beta Managed Agents support for `/v1/agents`, `/v1/sessions`, `/v1/environments` and related resources, so the helper module duplicates what the SDK offers. Because the support is beta, it sits in beta namespaces, which is where to look. The quick way to find the bindings is to search the SDK's GitHub repository for one of these terms, or for the equivalent namespace in that language:

```
BetaManagedAgents
beta.agents
beta.sessions
```

The matches lead to the classes and method signatures that can replace her raw calls.